`--no-agent-proxy-session-tokens` makes the Claude Code self-hosted runner register directly. As a result, the runner and its sessions hold tokens that also work without the self-hosted Agent Proxy. The option is off by default, and `SELF_HOSTED_RUNNER_NO_AGENT_PROXY_SESSION_TOKENS=1` is its environment variable form. The runner executes Claude Code cloud sessions on your hosts as part of self-hosted environments, which are in public beta on Team and Enterprise plans.

```bash
claude self-hosted-runner --environment-secret-file /etc/runner/secret \
  --no-agent-proxy-session-tokens
```